**Create a plugin returned `registration_pending`, so I resent it and got `409 plugin_name_taken`. What did I do wrong?**

The first request had already created the plugin, so the name was taken by your own call. In the Plugins API, `registration_pending` means the files were stored but skill registration with claude.ai did not finish. After Create a plugin, don't repeat the create. Take `details.plugin_id` from the `registration_pending` error and upload the same files as a version of that plugin.

Create a version works differently. There, the version was stored as `details.plugin_version_id`, and you do send the same request again. If the response has a `retry-after` header, wait that long first. The re-upload stores one more identical version.